`AnthropicRolesAssumeWithExternalIdAndPurpose` is the trust statement on the five retained-data IAM roles (ingest, read, maintenance, media-erasure and verify) that the Enterprise Frontier Safeguards (EFS) Terraform file creates for a customer-held Amazon S3 bucket. Each role is named `anthropic-efs-<role_digest>-<role>`, where the digest is 20 characters specific to the bucket. The statement allows `sts:AssumeRole` only to `anthropic-storage-broker-*` roles in Anthropic's AWS account, under these checks:

```hcl
"aws:PrincipalOrgID" = local.anthropic_aws_organization_id
"sts:ExternalId"     = local.external_id
"sts:SourceIdentity" = each.value.source_identities
```

The caller must belong to Anthropic's AWS organization, match the external ID, and present a source identity listed for that role.